**A blocked plugin or a caution banner in Claude**

An Enterprise user of Claude may see a caution banner on a plugin, or find the plugin blocked, at the moment of installing or updating it. The banner signals possible risk, whereas a block means malicious content was found. Both results come from skill scanning, a check that runs on plugins only if the Enterprise organization has enabled it.